A mobile developer named Tunde lets Claude Code look after his pull request in the background, but the gaps between check-ins keep changing. His team lead would like something predictable, roughly four checks an hour.

The difference comes from how he starts the `/loop` skill, which repeats a prompt while the session stays open. A bare `/loop` runs the built-in maintenance prompt (continuing unfinished work, tending the branch's pull request, then cleanup passes) at an interval Claude picks dynamically after each iteration. Adding only an interval runs the same prompt on a fixed schedule:

```text
/loop 15m
```

On Amazon Bedrock, Claude Platform on AWS, Google Cloud's Agent Platform and Microsoft Foundry, or with feature-flag fetching turned off, both the maintenance prompt and dynamically chosen intervals require Claude Code v2.1.248 or later.